# Troubleshooting: misreading a Claude API telemetry destination response

These entries cover code that parses the `telemetry_destination` object, which the Claude API returns from `POST /v1/organizations/telemetry_destinations`. A telemetry destination is an OpenTelemetry (OTLP/HTTP) endpoint that receives an organization's spans.

**Symptom: the check `state == "enabled"` is false just after creation.**
The `state` field is an object, not a string. A new destination starts enabled and comes back as:

```json
"state": {"type": "enabled"}
```

Compare `state.type` instead. A disabled destination has `type` `"disabled"` and a `reason` object.

**Symptom: `last_error` can't be found.**
It is neither at the top level nor directly under `delivery_health`. The path has one more level: `delivery_health.traces.last_error`. Its siblings are `last_error_at` and `last_success_at`. The top-level `traces` object is the wrong place to look, since it holds settings.

**Symptom: an error message is still present although spans arrive.**
A later successful delivery doesn't clear `last_error` or `last_error_at`. When `last_success_at` is later than `last_error_at`, a delivery has succeeded since that failure.

**Symptom: the header values sent at creation are missing from the response.**
This is expected. The optional `headers` body parameter registers request headers that go out with every delivery, but their values are write-only and the API never returns them. The response offers `header_names`, an array of strings, which confirms which headers are registered and nothing more. A script that needs a value again has to keep its own copy.